Before wiring Claude into a travel-flashcard app, a Rails programmer wants the smallest possible proof that a request works: ask one geography question, see one answer.

In the Anthropic Ruby SDK, that is a call to `client.messages.create` with three arguments: the model, a `max_tokens` limit, and a `messages` array.

```ruby
require "anthropic"

client = Anthropic::Client.new

message = client.messages.create(
  model: :"claude-opus-5-6",
  max_tokens: 16000,
  messages: [
    { role: "user", content: "What is the capital of France?" }
  ]
)

message.content.each do |block|
  puts block.text if block.type == :text
end
```

The model name, here Claude Opus 5.6, is written as a Symbol in the quoted form `:"claude-opus-5-6"`. Each message is a hash holding a `role` and its `content`. The reply comes back in `message.content` as an array of block objects, which is why the example prints only the blocks whose type is `:text`.